**When is it worth adding a scripts folder to a skill?**

The skill-development skill in Anthropic's plugin-dev toolkit gives two conditions for including one: the same code is being rewritten repeatedly, or deterministic reliability is needed. A skill's `scripts/` directory is an optional bundled resource that holds executable code, such as Python or Bash. The example that skill-development uses to illustrate the idea is `scripts/rotate_pdf.py`, a script for PDF rotation tasks. If either condition applies to a task in a Claude Code plugin skill, the code for that task is a candidate for `scripts/`.